"One slot per artifact" tells an eval runner built with the claude-api skill to put each output into `Turn.attachments`, the attachment list on a trace turn, exactly once. The runner does not also screenshot the output into a separate file, and it does not rely on a fenced block in the response text. The full viewer, `build-report.mjs`, does add an automatic "> Render" toggle to fenced `html`, `svg` and `json` blocks in an assistant turn's `content`, but it suppresses that toggle on any turn that already has attachments.